**Most-used-skills plugin (Claude Cowork)**

A bundle of a team's most-used skills is one of the two shapes of Claude Cowork plugin, the other being an end-to-end process. It covers a set of recurring jobs, and the skills inside don't depend on each other. A finance plugin of this shape can hold skills for variance analysis, financial modeling, investment-memo drafting and quarterly reports. New teammates install one thing and get the team's whole toolkit.